**Using a Claude Tag access bundle in guest or Slack Connect channels**

A team may want a Claude Tag access bundle to work in a channel that includes guests, or in a Slack Connect channel. Extending a bundle beyond member-only channels became an option with Claude Code 2.1.275 (September 17, 2026). The role named for making that choice was Owner, and the place to make it was Claude Tag settings. The feature was called attach conditions.